**Preparing an Android WebView for Zoom Virtual Agent**

The Zoom plugin is a Claude plugin for planning, building and debugging Zoom integrations. It lives in the partner-built section of Anthropic's knowledge-work-plugins GitHub repository, and its virtual-agent skill includes an Android concept file, `webview-lifecycle.md`. That file describes seven steps for an Android app that hosts Zoom Virtual Agent in a WebView, the Android component that displays web content inside an app.

The full sequence runs as follows. The app builds the intent, configures the WebView, injects the user context config, injects the bridge script, handles callbacks, routes URL actions and handoff payloads, and finally closes the view and cleans references. The first four steps cover setup and injection, and they are the subject of this passage.

Step one is to build an intent, Android's object for requesting an action, and the skill says that it carries two things: the URL and the policy flags. Step two configures the WebView itself. Here the skill names `JavaScriptEnabled` as a setting and lists multi-window support as optional.

Steps three and four are both injections, but each has its own timing. The user context config should be injected before page interaction. The bridge script comes next, and its timing is tied to a named event: the skill says to inject it on `zoomCampaignSdk:ready`. One injection is therefore defined by something that it must precede, while the other is defined by an event that it waits for.